**The life of a Zoom MCP token, in order**

This timeline follows one Zoom OAuth access token through its use with the partner-built Zoom plugin in Anthropic's knowledge-work-plugins repository, as the plugin's MCP OAuth setup guide describes it.

**At issue.** Authorization yields two values: an `access_token`, which the bundled MCP connector passes as a bearer token, and a `refresh_token`, which is later traded for fresh credentials.

**About 1 hour later.** The access token expires. The guide gives this lifetime as approximate.

**At refresh.** The `refresh_token` is exchanged for a new `access_token` and a replacement `refresh_token`. The request is a POST to `https://zoom.us/oauth/token`, with the app's client ID and client secret sent as basic auth through the `-u` flag:

```bash
curl -X POST https://zoom.us/oauth/token \
  -u "CLIENT_ID:CLIENT_SECRET" \
  -d "grant_type=refresh_token&refresh_token=YOUR_REFRESH_TOKEN"
```

**Once the refresh succeeds.** Two stored values are overwritten: the access token and the refresh token. The refresh token that was just used is treated as spent.

**At client update.** If tokens are injected through environment variables, `ZOOM_MCP_ACCESS_TOKEN` is set to the new value, and then Claude Code is restarted or the plugin is re-enabled.

The guide names five environment variables for this setup, covering the client credentials, the two access tokens and the refresh token:

```bash
ZOOM_CLIENT_ID=your_client_id
ZOOM_CLIENT_SECRET=your_client_secret
ZOOM_MCP_ACCESS_TOKEN=your_access_token
ZOOM_DOCS_MCP_ACCESS_TOKEN=your_docs_access_token
ZOOM_REFRESH_TOKEN=your_refresh_token
```